**Archive or delete a memory store (Anthropic Python SDK, beta)**

Archiving a memory store and deleting it are different requests with different results. The archive request is a POST to /v1/memory_stores/{memory_store_id}/archive, answered with a `BetaManagedAgentsMemoryStore`. The delete request uses the DELETE verb on /v1/memory_stores/{memory_store_id}, answered with a `BetaManagedAgentsDeletedMemoryStore`. On the client object (`client`) of the Anthropic Python SDK, the matching beta methods are `client.beta.memory_stores.archive(memory_store_id)` for the former and `client.beta.memory_stores.delete(memory_store_id)` for the latter.

```python
client.beta.memory_stores.archive(memory_store_id)  # BetaManagedAgentsMemoryStore
client.beta.memory_stores.delete(memory_store_id)   # BetaManagedAgentsDeletedMemoryStore
```